Mei, a game developer, has added a memory plugin to Claude Code and is unsure whether she must ask it to look things up every time or whether lookups happen without her.

With the Cognee Memory plugin, the answer depends on which memory she means. Session memory is searched automatically on every prompt. This happens via hooks, which are actions the plugin runs at set moments, so Mei doesn't need to request that search.

The `cognee-search` skill is for the cases that call for an explicit search. Its description names tasks such as searching the permanent knowledge graph and running a search filtered by category. If Mei wants something that was stored permanently in the Cognee knowledge graph, or wants results from a single category, she uses `cognee-search` explicitly.